**`source.type` of `"custom"`**

`"custom"` is a value of `source.type` on an RBAC Role object in the Claude API. It marks a role that the organization's administrators can change and delete. The value appears in results from the beta List RBAC Roles endpoint, `GET /v1/organizations/rbac_roles`, part of an API available to Claude Enterprise organizations only.

```json
{
  "source": {
    "type": "custom"
  }
}
```